Lead-triage, a skill in Anthropic's small-business plugin, is meant to be used when a business owner asks to prioritize, score or rank leads, asks "who should I call first," or asks about their pipeline. One nearby request goes elsewhere. If the owner wants the ranked leads turned into a call list with time blocked on the calendar, the request routes to `/call-list`, which runs lead-triage first and then books the time.